The RIA Sign plugin for Claude uses OAuth for authentication, with the user's RIA Sign account. Its marketplace listing also states a consequence of use: "Sending a document dispatches real WhatsApp messages to the signers." A send made from Claude through RIA Sign therefore reaches the actual people named as signers.